**Invoking plugin skills from Claude Code commands**

Plugin skills provide specialized domain knowledge, and a Claude Code plugin command can draw on one. Anthropic's plugin-dev command-development reference says to mention the skill by name, which hints that Claude should invoke it. The skill must be defined in the plugin's `skills/` directory. The reference's example, shortened here, names a skill called `api-docs-standards`:

```markdown
---
description: API documentation with best practices
argument-hint: [api-file]
---

Document the API in @$1 following our API documentation standards.

Use the api-docs-standards skill to ensure documentation includes:
- Endpoint descriptions
- Parameter specifications
```